`environments.work` under the beta client groups the queue stats and stop methods of self-hosted Claude Managed Agents (beta). Each SDK writes the path in its own style and ends it with the method name:

| Language | Stats | Stop |
| --- | --- | --- |
| Python, TypeScript, Ruby | `client.beta.environments.work.stats()` | `client.beta.environments.work.stop()` |
| Java, Rust | `client.beta().environments().work().stats()` | `client.beta().environments().work().stop()` |
| PHP | `$client->beta->environments->work->stats()` | `$client->beta->environments->work->stop()` |
| Go, C# | `client.Beta.Environments.Work.Stats()` | `client.Beta.Environments.Work.Stop()` |
| CLI | `ant beta:environments:work stats` | `ant beta:environments:work stop` |